**Q: New admin here. When Claude runs commands to analyze a file in Chat on Claude Desktop, can those commands reach the network?**

Only the hosts that you list. In Claude Desktop v2.42304.0 (2026-10-15), commands in Chat's file-analysis sandbox, the feature tied to the managed configuration key `chatAdvancedFileAnalysisEnabled`, became able to reach the hosts in `coworkEgressAllowedHosts`. Despite "cowork" in its name, that list began to govern the Chat sandbox as well.

With no list, or with an empty one, the sandbox's commands had no network access. If a command during file analysis needs to call an internal server, add that host to `coworkEgressAllowedHosts`. It is also worth reviewing an existing list, because the hosts already on it became reachable from Chat's sandbox in that release.